# Code review: a Python chat loop with cache diagnostics

This loop calls `claude-opus-5-6` on the Claude API with prompt caching and cache diagnostics, the feature that compares a request with an earlier one and reports why the cache missed. `SYSTEM`, `questions` and `new_request_id()` are the application's own.

```python
messages = []
prev_id = None
for question in questions:
    messages.append({"role": "user", "content": question})
    extra = {"diagnostics": {"previous_message_id": prev_id}} if prev_id else {}
    response = client.beta.messages.create(
        model="claude-opus-5-6",
        max_tokens=1024,
        cache_control={"type": "ephemeral"},
        system=f"{SYSTEM}\nRequest: {new_request_id()}",
        messages=messages,
        **extra,
    )
    print(response.diagnostics.cache_miss_reason.type)
    messages.append({"role": "assistant", "content": response.content})
    prev_id = response.id
```

**The first turn never opts in.** Skipping `diagnostics` while `prev_id` is `None` leaves no stored fingerprint for turn 1, so turn 2 gets `previous_message_not_found`. That result says nothing about whether the request changed. Pass the object every time: `None` on the first iteration, the previous response's `id` afterwards.

**The system prompt varies.** A request ID in `system` is a typical cause of `system_changed`, as a timestamp is. Keep the prompt a byte-stable constant and move the varying value into the `user` message being sent.

**The print is unguarded.** Both `diagnostics` and `cache_miss_reason` can be `None`; test each before reading `type`.

The last two lines of the loop are correct and stay.

```python
messages = []
prev_id = None
for question in questions:
    messages.append(
        {"role": "user", "content": f"Request: {new_request_id()}\n{question}"}
    )
    response = client.beta.messages.create(
        model="claude-opus-5-6",
        max_tokens=1024,
        cache_control={"type": "ephemeral"},
        system=SYSTEM,
        messages=messages,
        diagnostics={"previous_message_id": prev_id},
    )
    if (
        response.diagnostics is not None
        and response.diagnostics.cache_miss_reason is not None
    ):
        print(response.diagnostics.cache_miss_reason.type)
    messages.append({"role": "assistant", "content": response.content})
    prev_id = response.id
```